Two revocation requests that each carry an access token can have different outcomes in the beta for signing in with Claude. One ends just that token and returns an empty `revoked_connection_ids`. The other ends the sign-in connection linking the person and the app, with every access and refresh token in it, as long as the token sent is the newest refresh token or the access token that accompanied it. What separates them is the scope of the sign-in: only one that included `offline_access` creates a connection.